**Session ID was in Monday's remote list, and today its messages call gives 404. Nobody touched the session. Causes?**

Look at whatever the session belonged to. In the Compliance API (Claude Enterprise), remote sessions are deleted along with their parent:

- A cloud session that Claude started from a chat is deleted with that chat. This includes the case where your organization's custom conversation retention period deletes the chat.
- Sessions started by a scheduled task's runs are deleted when the task is deleted.
- In the new projects experience, a project's conversation and thread sessions are deleted when a user deletes the project.

After deletion, the remote session endpoints no longer return the session, and the messages endpoint answers 404 Not Found. The Compliance API can't recover the transcript, so you depend on a copy exported earlier.